How little can a request contain and still let Claude open and patch files? A ski resort's developer, who maintains the scripts behind the lift status page, expects to describe every field of a file operation by hand.

The text editor tool on the Claude API needs two keys for Claude 4 and later models: a `type` and a `name`. It is schema-less, which means that the request carries no input schema, because Claude's model already contains it. In the Python SDK:

```python
client = anthropic.Anthropic()

response = client.messages.create(
    model="claude-opus-5-6",
    max_tokens=1024,
    tools=[{"type": "text_editor_20250728", "name": "str_replace_based_edit_tool"}],
    messages=[
        {"role": "user", "content": "lift_status.py fails on startup. Can you fix it?"}
    ],
)
```

An optional `max_characters` key controls truncation when large files are viewed, and it works only with `text_editor_20250728` and later versions.